An IT administrator at a brokerage wants interns to use the Claude for Office add-in but not write their own skills, while everyone else keeps that ability. The add-in's bootstrap endpoint, an HTTPS GET handler the company hosts that returns per-user JSON at startup, handles this through the `disabled_features` key. The `/claude-for-msft-365-install:bootstrap` command in anthropics/financial-services documents it as a JSON array of feature slugs to lock for one user, using the same vocabulary as the manifest key:

```json
"disabled_features": ["skills.authoring"]
```

The administrator must watch one detail. The bootstrap value replaces the manifest's list for that user rather than adding to it. If the manifest already locks features org-wide, those slugs have to be repeated in the intern's array, or they drop out of that intern's list.